**Why a Claude Code API event shows `"third-party"` as the marketplace**

A marketplace value of `"third-party"` is a redaction. Claude Code applies it when a mod that comes from outside the official marketplace and built-in bundle calls `$.model`, and setting `OTEL_LOG_TOOL_DETAILS=1` removes it. The attribute in question is `marketplace.name` on the `claude_code.api_request` OpenTelemetry event. It is one of six attributes that attribute a request to a skill, plugin, agent or MCP; the others are `agent.name`, `skill.name`, `plugin.name`, `mcp_server.name` and `mcp_tool.name`.